**Are click positions from the Claude computer toolset percentages of the screen? And must my click handler return a success value?**

No to both. In a driver for the beta computer toolset (`BetaAbstractComputerToolset20260801`) in the Claude SDKs, Claude's coordinates are pixel positions in the screenshot image your driver returned. In Python, `left_click` receives `input.coordinate` as `[x, y]`, or as `None`, which means click at the cursor. `input.text` names a modifier to hold, such as `"shift"`. The method returns nothing, and Claude reads "Clicked."

```python
def left_click(
    self, context: BetaToolsetCallContext, input: BetaComputerLeftClickInput
) -> None:
    self.display.click(input.coordinate, input.text)
```

Here `self.display` is your own wrapper around whatever controls the desktop, such as a VNC client or `xdotool`. It needs to handle the `None` case.